**Filtering by tag fails with our top-level key, though I'm not grouping**

*I figured only grouping by project tag was off limits for a parent organization. My Usage and Cost Analytics API request just filters on one tag value, and it still comes back `400`.*

The restriction covers both operations. A request made with a parent organization's key fails with `400` whether it groups by project tag or filters by project tag.

Switch keys: send the request with the Analytics API key of the child organization whose usage you want. To cover several child organizations, use each one's own key in turn. Reporting by project and project tag is a beta feature that uses the header `analytics-usage-cost-2026-08-24`.